**Anthropic and Asana agents webinar: anything on rolling out across a global company?**

Yes, under the topic "Enterprise deployment realities." The on-demand webinar "How Anthropic and Asana transform work at scale with AI agents," hosted on claude.com, lists three subjects there: infrastructure resilience, compliance pathways, and scaling considerations for global organizations. This deployment topic is one of four that the webinar says attendees will learn. The other three are Asana's move from experimentation to scale, core value over feature chasing, and agent architecture in practice. Tony Chang of Asana and Janak Sevak of Anthropic are the featured speakers.